**Q: Several MCP servers failed in my Claude Code session and I only have my phone. Can I retry them remotely, ideally all at once?**

You can, provided the session runs in an interactive terminal. In that case the `/mcp` subcommands `reconnect`, `enable`, and `disable` work from both the Claude mobile app and the web over Remote Control, Claude Code's feature for driving a local session from another device.

Leaving off the server name retries every server that has failed or needs authentication:

```text
/mcp reconnect
```

To target one server, add its name without quotes. This example reconnects the claude.ai Slack connector:

```text
/mcp reconnect claude.ai Slack
```